**Q: I'm new to letting Claude run while my tools finish in the background. Am I right that I have to add some extra tool so Claude can pause once it runs out of other things to do?**

You're right. On the Messages API, Anthropic's async tools feature lets your app mark a tool result as `"status": "running"` and send the final result in a later message, while Claude keeps working. For the moment when Claude has nothing else to do, you add a tool named `wait_20261101` to the `tools` list in your request:

```
wait_20261101
```

With that tool in `tools`, Claude can wait for results that are still outstanding. Async tools work with Claude Opus 4.8 and newer models, though not in batch requests or for some organizations and platforms.